**Q: Our team ships agents in several languages, and I'm writing one shared guide. Can I say that editing the tool runner's parameters inside the loop suppresses its automatic history update everywhere?**

No, and Go is the clearest exception. The tool runner is a beta helper in the Claude API SDKs that runs tools and manages the conversation. In C#, Java and PHP, calling a state setter inside the loop makes it skip appending that turn. The Go runner appends the assistant message and the tool results on every turn, unconditionally. Assigning to its public `Params` field affects the next request but never cancels that append.

```go
// Go: the turn is still appended; only the next request changes.
runner.Params.MaxTokens = 2048
```

Give Go its own paragraph in the guide.